`/compact` is, as a general rule of thumb, the better pick over `/clear` in Claude Code when three things are true: you are working on a specific feature, you are running up against the context limit, and you need to continue. The command summarizes the session to free space in the context window, Claude's finite working memory, so context relevant to the current feature stays available. `/clear` would remove everything instead. Keep in mind that compaction can lose some details.